**Q: We deal with big API payloads too. Did Stairwell have to trim its API responses down before Claude could handle them?**

Not by Ben Smith's account. Smith, VP of Engineering at the cybersecurity company Stairwell, said in Anthropic's case study: "The context window is so much larger. We can literally take our API responses which were pretty big—probably 30-40,000 characters—and just paste it into Claude." The context window is the amount of text a model can take in at once, and the case study says Claude's large one allows Stairwell to analyze more data at a time. The size is Smith's estimate, probably 30,000 to 40,000 characters per response, and the case study doesn't say which Claude model version Stairwell used.